Two designers sign in to the same asset tool with different accounts, and the second one sees the first one's project files in the list. Noor, who wrote the tool's Model Context Protocol (MCP) client, finds that her cache stores resource listings under the server's address alone.

The server's `resources/list` result carried `"cacheScope": "private"`. In the MCP 2026-07-28 schema this value, analogous to HTTP `Cache-Control: private`, means that the response MAY be cached and reused only within the same authorization context. Caches MUST NOT be shared across authorization contexts; a different access token, for example, requires a different cache.

Caching is still permitted, so Noor doesn't have to turn it off. She keeps a separate cache for each access token, and a private listing fetched with one token is never served to a caller using another.